Six file types but only five distinct extensions describe Zoom cloud recording files, since TRANSCRIPT and TIMELINE both use .json. The other four are MP4 with .mp4, M4A with .m4a, CHAT with .txt and VTT with .vtt. This list of six comes from the File Types Reference table of the Recording & Transcription guide, which belongs to the partner-built Zoom plugin for Claude in anthropics/knowledge-work-plugins.